**My agent made a dozen tool calls and its total output went far past `max_tokens`. Bug?**

No, that is expected. In the Messages API, `max_tokens` applies to each request, and a tool-call loop is made of many requests, so the value doesn't bound the loop as a whole. With interleaved thinking, where Claude can reason again after each tool result, any of those requests can include a fresh round of thinking.

For guidance that covers the full turn, use a task budget, which gives Claude a target for the turn. Treat the two as separate controls: `max_tokens` limits one request's output, and the task budget is what Claude aims for across the turn.